**Q: Recurring jobs in Cowork: possible? And does my computer need to be on when they fire?**

Yes to the first, no to the second. The Claude Cowork feature you want is scheduled tasks. You create and save a task, then have Claude run it either on demand or automatically on a cadence that you choose.

Scheduled tasks run in the cloud, so they need no device online at the time. Your laptop can be closed and your phone switched off, and Claude can still complete the work automatically. The on-demand option means a saved task is also useful for work that you repeat at irregular times. Cowork itself requires a paid plan: Pro, Max, Ultra, Team or Enterprise.